# Before and After: Turning a Single Call into a Stream in Go

A program written with the Anthropic Go SDK can print a finished answer or print text as it arrives. Here the same prompt to Claude Opus 5.6 is handled both ways, with `client` created by `anthropic.NewClient()`.

## Shared parameters

```go
params := anthropic.MessageNewParams{
	Model:     anthropic.ModelClaudeOpus5_6,
	MaxTokens: 1024,
	Messages: []anthropic.MessageParam{
		anthropic.NewUserMessage(anthropic.NewTextBlock("What is a quaternion?")),
	},
}
```

## Before

```go
message, err := client.Messages.New(context.TODO(), params)
if err != nil {
	panic(err.Error())
}
for _, block := range message.Content {
	if textBlock, ok := block.AsAny().(anthropic.TextBlock); ok {
		fmt.Println(textBlock.Text)
	}
}
```

This version checks `err`, walks the content blocks and prints those that are text.

## After

```go
stream := client.Messages.NewStreaming(context.TODO(), params)

message := anthropic.Message{}
for stream.Next() {
	event := stream.Current()
	err := message.Accumulate(event)
	if err != nil {
		panic(err)
	}

	switch eventVariant := event.AsAny().(type) {
	case anthropic.ContentBlockDeltaEvent:
		switch deltaVariant := eventVariant.Delta.AsAny().(type) {
		case anthropic.TextDelta:
			print(deltaVariant.Text)
		}
	}
}

if stream.Err() != nil {
	panic(stream.Err())
}
```

## What changed

1. **The return value.** The context and parameters are untouched, but `NewStreaming` hands back a stream alone. Failure is reported by `stream.Err()`, consulted after the loop finishes.
2. **The iteration.** `stream.Next()` moves forward and `stream.Current()` yields the event at that position.
3. **The source of `message`.** It begins as an empty `anthropic.Message{}`, and `Accumulate` merges one event into it per pass. That method returns an error of its own to test.
4. **The text lookup.** One type assertion becomes two nested type switches. The outer switch selects `anthropic.ContentBlockDeltaEvent`. The inner one inspects that event's `Delta`, the incremental change, and selects `anthropic.TextDelta`, where `Text` is the newly arrived text.